**Q: Claude Fable 5.1, roughly 100K tokens cached: price of breaking the cache vs. keeping it?**

Anthropic's October 2026 test priced the prompt side of one Messages API request on a cached 101,000-token conversation, from the `usage` fields at list prices with the 5-minute cache. On Claude Fable 5.1 the results were:

| Change | Cost |
| --- | --- |
| System prompt edit | $1.26 |
| Top-level effort change | $1.02 |
| Mid-conversation system message | $0.026 |
| Per-message effort change | $0.025 |

The first two changes wrote all or most of the prompt to the cache again, while the last two read it. A system prompt edit can also get a 400 error on the Claude API when the request sends an earlier thinking block back.